An IT lead ships a company status line and several hooks for Claude Code. An employee's plugin changes an environment variable mid-session, and she asks what her commands will see.

According to the sec-default README, an organization-defined hook is one in managed settings, one of a plugin managed settings install, or the managed status line and file suggestion commands. Its command starts from the environment, and is wrapped in the `CLAUDE_CODE_SHELL_PREFIX`, as they stood before any `$.env.set` write a person's plugin made in the process. A variable that plugin set or deleted reads as before, absent if it was absent. A managed HTTP hook's header variables and the time allowed to session-end hooks are read likewise. What an organization's plugin writes still reaches the hook, and a value a later settings reload puts over the person's plugin's value stands too.